Managed Agents offers event deltas, its live previews of response text during generation, in beta on four platforms: the Claude API, Amazon Bedrock, Claude Platform on AWS, and Claude Models on Google Cloud (Anthropic managed). The status and the model coverage do not vary across that list, since each platform provides the feature as a beta for all models. The required beta header is `managed-agents-2026-04-01`.